**Recording what an agent asked and what the customer picked**

Nadia builds a kitchen-renovation planner on the TypeScript Agent SDK. Partway through a session, Claude stops to ask the customer about cabinet style and budget tier. Nadia wants to store each question, the choices offered and the pick, and she has been copying text out of the chat window to do it.

The built-in `AskUserQuestion` tool already returns this data as an `AskUserQuestionOutput`, a type exported from `@anthropic-ai/claude-agent-sdk/sdk-tools`. Its `questions` array gives each `question`, `header`, `multiSelect` flag and `options`, and every option has a `label`, a `description` and an optional `preview`. The customer's `answers` arrive as a `Record<string, string>`. Three further fields are optional: `response`, `annotations` and `afkTimeoutMs`.

```typescript
import type { AskUserQuestionOutput } from "@anthropic-ai/claude-agent-sdk/sdk-tools";

function logExchange(out: AskUserQuestionOutput) {
  for (const q of out.questions) {
    console.log(q.header, q.question, q.multiSelect, q.options.map((o) => o.label));
  }
  console.log(out.answers);
}
```